**A 403 from Anthropic's sample Claude Tag gateway**

An agent, meaning Claude's identity in a Slack channel, receives 403 from Anthropic's Python sample gateway for Claude Tag by default when its subject is missing from `principals`. The full subject is logged, but confirm that it begins with your **Subject prefix** (`wimse://identity.anthropic.com/org/<your organization ID>/agent/`) before listing it. Never add one that fails, and delete existing entries that fail. The control subject, reserved for the console's connection check, always keeps its own exact `principals` entry. To admit all of your organization's agents without listing each, key an entry by the prefix under `organization_principals`.